A consultant builds Slack automation for several clients, from a two-person pottery shop to a national car-rental company. She would like one script that manages each client's Claude setups and where they are attached, instead of configuring them by hand.

The Claude Tag API covers that work through Bundles, the setups that carry instructions and grant access, and Bundle targets, which record their attachment to Slack channels or workspaces. It is available to Claude Enterprise organizations only, so her first step with each client is to confirm that the organization is on Claude Enterprise. Any client that isn't falls outside the script.

The API is in beta, and its beta header is `experimental-claude-tag-2026-10-21`. In the Python SDK, Bundle target calls sit under `client.beta.organization.claude_tag.bundles.targets`.